Sofia runs the servers for a small coaching platform. The browser app must fetch an authorization token from her backend before joining a video call, and the browser rejects the request as cross-origin. For the Zoom Video SDK that token is the signature, a JWT, and the endpoint that serves it must be reachable from the frontend without CORS issues. The Video SDK skill in the partner-built Zoom plugin (anthropics/knowledge-work-plugins) recommends a same-origin proxy in Nginx:

```nginx
location /api/ {
    proxy_pass http://YOUR_BACKEND_HOST:3005/api/;
    proxy_http_version 1.1;
    proxy_set_header Host $host;
}
```

`YOUR_BACKEND_HOST` stands for her backend's host. Because requests under `/api/` now go to the same origin as the page, the frontend uses a relative URL:

```javascript
const response = await fetch('/api/signature', { ... });
```